A consultant's document analysis agent runs on an earlier Claude model. It works on small batches, but on a large batch it dies partway through when the API refuses a request. The Claude Cookbook's context engineering notebook (March 20, 2026) described this failure: earlier Claude models cap at a 200K-token context window, and once context exceeds that limit the API rejects the next request. An agent with no context management stops mid-run and cannot continue. Viewed against that cap, the notebook's baseline agent completed three turns, reaching 168,242 tokens, before the next request at 332,821 tokens would have been rejected. He can reduce what the window holds with compaction or tool-result clearing, both of which have first-party API support. Claude Sonnet 4.6 and Claude Opus 4.6 offer a 1M-token window, where this run fit, although recall still degrades as context grows.